**Q: Signature verification fails on every Managed Agents webhook even though my secret is right. I parse the body with Flask's `get_json()` and dump it back to a string first. That's the same JSON, so it shouldn't matter?**

It matters. The MAC, the message authentication code that signs each delivery, depends on the exact bytes Anthropic sent. Parsing and re-serializing the JSON changes those bytes and breaks the MAC, even when the data is equivalent. Flask's `.get_json()` and Express's `.json()` both lead to this failure.

Give `client.beta.webhooks.unwrap()` the raw request body. With the Python SDK and Flask:

```python
event = client.beta.webhooks.unwrap(
    request.get_data(as_text=True),
    headers=dict(request.headers),
)
```

You don't need to parse the JSON yourself, because `unwrap()` returns the parsed event.